An agricultural co-op collects scouting notes from its growers and turns them into a monthly pest report. The developer expects about 10 million input tokens and 2 million output tokens a month, and the board wants a cost figure before it approves Claude Opus 5.6.

Claude Opus 5.6 is priced at $4 per million input tokens and $20 per million output tokens. At base prices, the month costs $40 for input plus $40 for output, or $80. Output tokens cost five times as much as input tokens, which is why the smaller volume makes up half of the bill.

Sending the same work through the Batch API lowers the figure, because Batch API requests get a 50% discount on both input and output. The co-op's month with Claude Opus 5.6 then comes to $20 plus $20, or $40.